`design.canva.ai` is the host of the thumbnail URLs that Canva's autofill response returns, according to the social-content-engine skill in Anthropic's small-business plugin. The skill describes these CDN links as short-lived and authenticated, expiring within minutes. When Claude embeds one as a markdown image, as below, it has turned into a broken gray "Show Image" placeholder by the time the message is shown.

```
![Hero 1](https://design.canva.ai/xxx)
```